To take a meeting password correctly from a Zoom invite link, code parses the link and reads its `pwd` parameter with `new URL(inviteLink).searchParams.get('pwd')`. The Zoom plugin's troubleshooting guide, in the anthropics/knowledge-work-plugins repository, suggests this when the Zoom Meeting SDK for Web turns down an apparently correct password. Passing the URL-encoded password directly is one possible reason, along with space or encoding problems and a password changed after the developer got it. The resulting failure is Error 3004, "Wrong meeting password".